`custom_id` is a string identifier in the Claude API's Message Batches. The developer provides it, creating one for each request in a Message Batch. Its value must be unique for each request within that Message Batch, so two requests in the same batch cannot share one. The field appears again on each line of the batch's results, where it is useful for matching a result to its request.